**Q: Can I cap my Managed Agents agent at three fetches and restrict it to one folder of our docs site?**

Neither is possible through the web fetch settings in Claude Managed Agents, which are fewer than those in the Messages API. A cap on fetch count would need `max_uses`, and that setting is not available in Managed Agents. The same goes for `citations` and `cache_control`. Restricting to a folder would need a path, and domain lists in Managed Agents cannot include paths.

What you can configure goes on the `web_fetch` entry of the agent toolset: domain lists without paths, and `max_content_tokens`, which guards against fetching content so large that it consumes excessive tokens. In the Messages API, by contrast, `max_uses` and `citations` are set on the `web_fetch` tool in the request's `tools`.